**Which directories can the agent's file tools reach in a self-hosted Managed Agents sandbox? I'd like to expose a reference folder that they can't modify.**

`AgentToolContext`, the SDK context used with the agent toolset, confines `read`, `write`, `edit`, `glob` and `grep` to the working directory plus a list of allowed roots. A second list marks read-only roots, and `write` and `edit` refuse any path under those. The two options are spelled `allowed_roots` / `allowedRoots` / `AllowedRoots` and `read_only_roots` / `readOnlyRoots` / `ReadOnlyRoots`, depending on the SDK.

For a reference folder outside the working directory, add it to `allowed_roots` and list it in `read_only_roots`. Memory store directories need no entry from you, because `EnvironmentWorker` adds them to these lists itself. None of this restricts `bash`.